Before opening a long purchase agreement, a paralegal named Dmitri wants a sense of what kinds of contracts usually count as important enough to disclose. The material-contract-schedule skill, in the corporate-legal plugin of Anthropic's claude-for-legal repository, lists common categories of prongs (the individual tests in a Material Contract definition):

- dollar-value threshold (annual or aggregate)
- term length
- change-of-control or anti-assignment provision
- exclusivity or non-compete
- top N customer or supplier contracts
- real property leases
- IP licenses (in-bound and out-bound)
- related-party agreements
- government contracts
- contracts outside the ordinary course

The skill warns that these categories are things to look for and are not a substitute for reading the purchase agreement. The list that the agreement uses controls, so Dmitri must work from his deal's actual definition.